**Saving a whole file to disk (TypeScript Agent SDK)**

To put a file on the local filesystem, an agent built with the TypeScript Agent SDK passes a path and the text to store there. Take care with paths already in use, because an existing file is overwritten. The tool that behaves this way is `Write`, and its `FileWriteInput` type makes the strings `file_path` and `content` mandatory:

```typescript
const input: FileWriteInput = {
  file_path: "notes.md",
  content: "# Release notes\n",
};
```